**Scheduled tasks in unified Claude**

Scheduled tasks are tasks you ask Claude to run on a recurring schedule in the unified Claude experience, where chat and Claude Cowork share one conversation. They can run in the cloud, so they keep going when your computer is off. With Slack connected, for instance, you can ask "Every weekday at 8 AM, summarize new messages in my team's Slack channels." Unified Claude is available on Pro, Max, and Ultra plans, and on Team and Enterprise plans where **Chat and Cowork unified** is turned on.